Dmitri maintains a data-processing library and likes sending long refactoring jobs to run away from his laptop. He is uneasy about a remote job reaching arbitrary websites, and wonders whether it can be kept to his package registry or cut off entirely.

Claude Code cloud sessions in Anthropic-hosted environments have network access controls for this. The session's virtual machine (VM) starts with network access that is limited by default. It can be configured further in two directions: network access can be disabled, or it can be set to allow only specific domains. Dmitri could allow just the domain he needs, or disable access for a job that needs none. This applies to Anthropic-hosted environments; in a self-hosted environment, network egress is the organization's own responsibility.